Busy stakeholders may skim a spec, so the document should convey its gist through headers and bold text alone. To meet that aim, Claude is instructed to produce the spec or PRD (product requirements document) in markdown, with clear headers, and to keep it scannable. The instruction belongs to the write-spec skill, which ships in Anthropic's product-management plugin.